Identity engineer Olumide has written three allow/deny rules for the Claude Office add-in. His team already stores some per-user add-in settings as attributes in Entra, and he assumes the rules can go there as well.

They can't. The rules form the `access_policies` key, a JSON array of statements gating add-in features, and it belongs in one of two places: the manifest, or the bootstrap endpoint that returns per-user JSON at startup. There are two reasons. It is not one of the eight keys that Anthropic's Entra app carries as extension attributes, and more than one statement soon outgrows an attribute's 256-character cap anyway.

Olumide passes it when generating the manifest with `/claude-for-msft-365-install:manifest`, in this shape:

```bash
access_policies='[{"effect":"deny","action":"addin.access","resource":{"type":"open_file","identifiers":[{"type":"mip_label_guid","equals":"<guid>"}]}}]'
```